**Troubleshooting: 400 errors after changing the model ID to `claude-opus-5-6`**

A Messages API request that succeeded on an older model can be rejected by Claude Opus 5.6. Check these five causes against the model you started from.

**The request sets a sampling parameter.** *From Claude Opus 4.6, 4.5, or 4.1.* Including `temperature`, `top_p`, or `top_k` can trigger the error, and default values are no exception. Leave all three out and steer the model through the prompt.

**The last message is an assistant turn that you wrote.** *From Claude Opus 4.5 or 4.1.* This technique, prefill, is rejected. Switch to structured outputs, which constrain the answer to a JSON schema, or put the instructions in the system prompt.

**The request body contains `output_format`.** *From Claude Opus 4.5 or 4.1.* The parameter is deprecated and fails without the `structured-outputs-2025-11-13` beta header. Relocate its value to `output_config.format`.

**A schema uses a nonstandard keyword.** *From Claude Opus 5.5 or earlier Opus models, Claude Sonnet 5.5, or Claude Sonnet 5.* With structured outputs or strict tool use (schema-constrained tool input), most keywords foreign to JSON Schema are refused. Delete them. In place of `nullable`, write an `anyOf` containing the original schema and `{"type": "null"}`. Altering a tool's schema counts as an edit to earlier turns, so prefer making the fix in new conversations.

**The message starts with `'claude-opus-5-6' does not support tool types:`.** *From Claude Opus 5 or earlier Opus models, or Claude Sonnet 5.* On the Claude API, this text is followed by the rejected type. If it names an earlier computer use version such as `computer_20250124` or `computer_20251124`, replace that tool with the `computer_toolset_20260801` toolset.